Passing 80% of the conformance tests, adding new protocol features within 6 months, fixing critical bugs (those labeled `P0`) within two weeks and triaging issues within a month are the numeric targets for one class of Model Context Protocol (MCP) SDKs. Such an SDK also has one or more stable releases, basic documentation of the core features, a published update policy for dependencies, and a published plan toward Tier 1 or an explanation of why it stays where it is. That class is Tier 2, Commitment to Full Support.